# Built-in and custom RBAC Roles compared

The `anthropic_beta_rbac_roles` data source, part of the Anthropic Terraform provider (public beta), lists RBAC (role-based access control) Roles. Each listed role has a `source` attribute that tells whether the role is built-in or custom. It does so through two nested attributes, `built_in` and `custom`, which the provider's documentation describes as follows.

| | `built_in` | `custom` |
|---|---|---|
| Can the organization's administrators change it? | No | Yes |
| Can the organization's administrators delete it? | No | Yes |

A `built_in` role is provisioned by Anthropic and lies outside the administrators' power to change or delete. A `custom` role is one that the organization's administrators are free to change and to delete.

## How naming differs

Both kinds of role carry a `display_name`, the name of the RBAC Role. For a built-in role, that value is Anthropic's name for the access that the role grants. Administrators cannot change a built-in role, but its name is still not fixed, because Anthropic may change it. The documentation therefore advises storing the role's `id` when a lasting reference to the role is needed.

## Two kinds today, possibly more later

The comparison above has two columns, but the set of kinds is not closed. The documentation for `source` states: "More values of `type` may be added, so do not treat every role that is not `built_in` as `custom`." A role's failure to be `built_in` is thus not enough to conclude that it is `custom`, or that administrators can change and delete it.